An integrations developer connects Claude Code to two external tool servers. One uses a sign-in token that eventually expires. The other expects request headers whose values change, so a fixed value will not do.

These are MCP servers, and two Claude Code releases dealt with his cases. In 1.0.110, OAuth tokens for MCP began to refresh proactively before expiration, which means the refresh happens ahead of the expiry rather than after it. In 1.0.119, Claude Code gained support for dynamic headers for MCP servers through this configuration:

```
headersHelper
```

For the first server he needs 1.0.110 or later. For the second he needs 1.0.119 or later, and `headersHelper` is the configuration to use.